To promote a legal-research tool from development to production, Hana edits one line of Terraform, swapping the `workspace_id` value for the production workspace's ID. She keeps her Developer API key, which is scoped to the development workspace, and the run ends in an error.

In the Anthropic Terraform provider, `workspace_id` is a check and doesn't select anything. The credential determines the workspace that the provider acts in, and the provider stops whenever that differs from the pinned one. Hana's key acts in development, so she needs a credential that acts in production, such as a Developer API key scoped to that workspace.

One kind of credential does follow the argument. A personal or service account key scoped to the organization acts in whichever workspace `workspace_id` names. Even then, the provider stops with an error if the key can't use that workspace.